The director of a small animal rescue wants a captioned promotional clip, and before approving it she wants to see what each part of the work will cost.

The quickdesign skill in the anthropics/claude-plugins-community repository tells Claude that the plan summary it shows the user must list auto-subtitling as a cost line separate from video generation, with a total. The skill's example, where "cr" means QuickDesign credits and R2V is reference-to-video, reads:

> "Plan: 3-segment UGC video (Seedance R2V) → 1500cr + auto-subtitle on final 36s concat → 36cr. Total: 1536cr. OK?"

Captioning is its own step, run with `quickdesign video subtitle` after generation, and it has its own price of 1 credit per second with a 20-credit minimum per call. That rate is why the 36-second concatenated video in the example adds 36 credits.